Tomasz is a backend developer who asks Claude to draft his team's release write-ups. He keeps a text file of instructions describing the steps and order his team follows, and he pastes the whole thing into each new conversation before getting to the actual request.

What he has improvised matches Skills in Claude. Skills are reusable instruction sets that teach Claude specialized workflows. His pasted file is a set of instructions, it describes a workflow particular to his team, and he needs it again and again, which is why the feature fits.

It helps to separate Skills from artifacts, another Claude feature built around reuse. An artifact is an output created with Claude, such as a document, deck, design, dashboard or prototype. A Skill is a set of instructions that teaches Claude a workflow. Tomasz's finished write-up could be an artifact, while the procedure behind it belongs in a Skill.